**Q: If self-hosted Claude Managed Agents lets me save an agent in fast mode, that validates the whole setup, doesn't it?**

It validates only half. An agent requests fast mode by setting `speed` to `"fast"`, and two conditions have to hold for it to work.

The first is that your server accepts fast mode for the model. A successful save confirms this, because otherwise saving fails with `fast speed not supported for model`.

The second is that your inference provider, the backend that answers the server's model calls, serves the model in fast mode. Saving doesn't confirm this. If the provider doesn't serve it, the agent saves without complaint and its turns can fail later.

Leave `speed` out unless you know that both conditions are true.